Six weeks after launch, an elevator-maintenance firm's vendor starts requiring an account identifier. A Go developer tries to patch it into the dispatch agent's existing login record.

That record is a `wag` credential, used for workload authorization grants in Claude Managed Agents (beta, by request), through which an agent calls an MCP server under its own identity. The account identifier, `aud_tenant`, belongs to the `auth` object (`Auth` in Go and C#), and fields in `auth` can't be updated. Only `display_name` and `metadata` can change. They are `DisplayName` and `Metadata` in Go and C#, and the first is `displayName` in Java and PHP.

Changing an `auth` field means replacing the credential:

1. Record the credential's current values.
2. Archive or delete the credential.
3. Create a new one with the old values plus `aud_tenant`.

A new URL or scope requires the same three steps.